**Adding a memory edit from Settings > Your Claude (legacy memory)**

An edit is how a user of the legacy Claude memory experience puts specific information into Claude's memory. In the updated Settings layout, the user goes to Settings > Your Claude, selects "Open" or "Manage" next to Claude's memory, and adds the information there as an edit. This is useful when an import from another AI provider didn't retain a detail. The steps apply to accounts whose updated Settings layout shows Generate memory from chat history, which marks the legacy experience. The older Settings layout uses Settings > Capabilities instead.